A 400 error is what the Claude API returns when a request to Claude Sonnet 5.5 (`claude-sonnet-5-5`) sets `thinking: {"type": "disabled"}`. To stop this model from thinking ahead of its response (up-front thinking), keep effort at `high` or lower and use the `between_tools` type. The `thinking` object must contain that type and nothing else. A matching request fragment looks like this:

```json
{
  "model": "claude-sonnet-5-5",
  "thinking": {"type": "between_tools"},
  "output_config": {"effort": "medium"}
}
```